# Organization policy and Claude Code cloud sessions

An organization decides whether Claude Code cloud sessions are available through a policy named `allow_remote_sessions`. With that policy off, cloud sessions are unavailable, and so are the commands that use them. Claude Code reports the denial this way:

```text
Cloud sessions are disabled by your organization's policy. Contact your organization admin to enable them.
```

The message appears in two situations: when you create a cloud session from the terminal, and when you submit a command that needs cloud sessions, such as `/teleport`, `/remote-env`, or `/web-setup`. Before v2.1.268, submitting one of those commands returned `Unknown command` instead. Local sessions remain the way to keep working. Organizations with the HIPAA configuration applied have separate guidance for cloud sessions and Remote Control.

A second form of the denial tells you whose policy was consulted:

```text
Cloud sessions are disabled by your organization's policy. This session is using ANTHROPIC_API_KEY, so Claude Code checked the policy for the organization that key belongs to. Cloud sessions use your claude.ai login.
```

When the denial names a credential in use by the session and closes with `Cloud sessions use your claude.ai login.`, the policy Claude Code checked belongs to the organization that issued the credential. Your claude.ai login may belong to another organization, so "your organization" in the first sentence is not necessarily the one you sign in to.

The credential form shows up when you start, resume, or message a cloud session from your shell, for example with `--cloud` or `--teleport`. Versions before v2.1.296 printed the contact-your-admin wording in this case as well.